A site reliability engineer gets a ticket asking her to stand up usage data collection for the coding assistant that her colleagues run, and she would prefer not to write the configuration from nothing. The Claude Code ROI Measurement Guide (GitHub repository anthropics/claude-code-monitoring-guide) supplies it. The guide's telemetry setup, meaning its arrangement for gathering usage metrics, is a complete Prometheus and OpenTelemetry configuration. Three files in the repository make up the Docker Compose and metrics collection setup:

```
docker-compose.yml
prometheus.yml
otel-collector-config.yaml
```

She can take these three files as the collection setup and read `claude_code_roi_full.md`, the complete implementation guide, for the detailed setup instructions. Telemetry is one part of a larger walkthrough that also measures costs, tracks productivity and calculates the return on investment of Claude Code.